Claude Sonnet 4.6 trails the current lineup in how recent its knowledge is. Its reliable knowledge cutoff, the date through which knowledge is most extensive and reliable, is August 2025, and its separate training data cutoff is January 2026. Claude Fable 5.2 and Claude Haiku 5.5 have reliable cutoffs of June 2026, and Claude Opus 5.6 and Claude Sonnet 5.6 reach October 2026.